A dashboard at a solar installer has a bar labeled "no team," and it grew sharply once staff began using Claude Tag. Everyone at the company belongs to a team, so the number looks wrong.

The data comes from the company's AI security server for Inference hooks, the Claude Enterprise-only feature that sends governed requests out for an allow or deny verdict. Many requests from Claude Tag have a null `actor.id`, and every request with a null `actor.id` has `actor.groups` null or absent. The same thing happens when Anthropic can't look up the groups. In both cases the groups are unknown. Only an empty list means the user is in no groups.

The fix is a separate bucket, plus a default policy for it:

```python
groups = frame["actor"].get("groups")
if groups is None:
    bucket = "unknown"
elif not groups:
    bucket = "no groups"
else:
    bucket = "has groups"
```